A tax manager at a retail group asks when she should expect to be needed during month-end, and what must be finished before she starts. The typical 5-day close calendar in the close-management skill of Anthropic's finance plugin places her work on T+4, counting T+1 as the first business day after month-end.

The day before, T+3, belongs to the accounting team and consolidation. It covers balance sheet reconciliations, intercompany reconciliation, eliminations, the preliminary trial balance and preliminary flux, an early look at variances.

T+4 covers the tax provision, equity roll-forward, draft financial statements, detailed flux analysis and management review. Tax, the controller and financial planning and analysis (FP&A) are responsible. The skill's dependency map notes that the tax provision needs pre-tax income finalized and depends on the level holding the balance sheet reconciliations. Qualified financial professionals should review close activities, as the skill does not provide financial advice.